An investor asks a logistics founder why customers would pick her over a rival company. She realizes she has spent months on her own roadmap and barely looked at what the rival offers.

There is a name for this in Anthropic's Founder's Playbook: competitor neglect. The guide defines it as the startup-specific tendency to focus so intensely on one's own vision and execution that one systematically underweights what others are doing in the same space.

The antidote it offers is to ask Claude for the most compelling argument that a competitor would succeed while the founder does not. According to the guide, Claude can analyze why the competitor's approach is actually better, why customers would choose it, and why the founder's potential differentiators may not be as defensible as she thinks.